# How to handle stop reasons in a TypeScript MCP client's query loop

These steps follow the `processQuery(query: string)` method from the TypeScript track of the Model Context Protocol (MCP) "Build an MCP client" tutorial, which uses `@anthropic-ai/sdk` with `ANTHROPIC_MODEL = "claude-haiku-5-5"`, `MAX_TOKENS = 10000` and `MAX_TOOL_TURNS = 10`. The `stop_reason` field of a Messages API response says why the reply ended.

**1. Record the history length, add the query and call Claude each turn.**

```typescript
const historyLength = this.messages.length;
this.messages.push({ role: "user", content: query });
const finalText: string[] = [];

for (let turn = 0; turn <= MAX_TOOL_TURNS; turn++) {
  const response = await this.anthropic.messages.create({
    model: ANTHROPIC_MODEL,
    max_tokens: MAX_TOKENS,
    system: SYSTEM_PROMPT,
    messages: this.messages,
    tools: this.tools,
  });
```

**2. Check for a refusal first.** Truncating the array to the saved length removes the refused query, so a follow-up question does not resend it.

```typescript
  if (response.stop_reason === "refusal") {
    this.messages.length = historyLength;
    finalText.push("[The model declined to answer; the query is not kept in history]");
    break;
  }
```

**3. Collect the text, then check for a cutoff.** Gathering text blocks before this test keeps the partial reply in the output.

```typescript
  for (const block of response.content) {
    if (block.type === "text") finalText.push(block.text);
  }

  if (response.stop_reason === "max_tokens") {
    finalText.push("[Reply cut off at the max_tokens limit]");
    break;
  }
```

**4. Finish on any remaining reason other than `"tool_use"`.** Store the reply only when it has content, because the Messages API rejects an empty assistant message.

```typescript
  if (response.stop_reason !== "tool_use") {
    if (response.content.length > 0) {
      this.messages.push({ role: "assistant", content: response.content });
    }
    break;
  }
```

A response that passes all three checks is a request to use tools, and the rest of the loop body runs those calls.